The board of a payments startup wants monthly results two days earlier, and the finance director must show how five days of work could fit into three. The close-management skill in Anthropic's finance plugin describes an accelerated close with a 3-day target for organizations seeking a faster close.

T+1, the first business day after month-end, carries all journal entries (automated and manual), all subledger reconciliations, bank reconciliation, intercompany reconciliation and the preliminary trial balance. T+2 carries all balance sheet reconciliations, the tax provision, consolidation, draft financial statements, flux (variance) analysis and management review. T+3 is left for final adjustments, hard close, the reporting package and the forecast update.

Management review thus moves from T+4 in the skill's typical 5-day calendar to T+2. The schedule has prerequisites, including automated recurring entries and continuous reconciliation. The skill is not financial advice; qualified financial professionals should review close activities.